The Plugins API holds plugin versions, and on Claude Enterprise a customer-managed encryption key (CMEK) encrypts six parts of each one:

- display name
- description
- version number
- release notes
- files
- list of components, such as the version's skills and commands